# Reviewer questions and answers: Claude Desktop on Claude for Government

**Does any traffic leave the FedRAMP High boundary?**
The search provider's API is the one case where traffic egresses the Claude for Government FedRAMP High boundary. Web search itself is operated by Anthropic inside the boundary, and Anthropic holds a zero-data-retention agreement with the provider.

**Does web search require a connector?**
No separate connector is needed, since search is built in. An administrator enables the **Web search** card on the Config page and must acknowledge a disclosure about this data flow before search is enabled.

**Does the application encrypt stored conversations?**
It does not encrypt those local files. Encryption at rest comes from full-disk encryption on the workstation, for example BitLocker, FileVault or LUKS.

**Connector credentials are protected by operating system encryption. Does that cover conversations?**
It does not apply to conversation content.

**Can sensitive text end up outside the transcripts?**
Yes. After a crash, an unencrypted crash dump can remain in the application data directory, the local folder where Claude Desktop keeps conversation content. Such a dump can contain conversation text or a credential.

**Can an administrator place a legal hold on a user's conversations?**
No hold exists in the admin portal, and no setting prevents users from deleting their own history. An administrator who wants to keep a copy backs up the user's data. This answer covers Claude Desktop; data from the Claude for Government web app is a separate topic.